Admins who wanted one place to manage Claude Desktop alongside Anthropic's coding tool and its Microsoft 365 add-ins got that option in beta on November 20, 2026. On that date Anthropic's changelog reported that Claude Code and Claude for Excel, PowerPoint, Word, and Outlook can be managed from the console admins already use for Claude Desktop. That console is the Enterprise Admin Console.